A sales director at an industrial software vendor has just been handed forty new target companies and knows little about any of them. She wants to learn what each one cares about, who buys, and what it already runs. Draup for Sales, a plugin listed in the Claude marketplace at claude.com/marketplace/plugins/draup-for-sales, is built for this kind of research. Its listing describes it as account intelligence for B2B sellers, meaning people who sell to other businesses. It covers six areas for any company: priorities, buyers, signals, tech stack, deals and hiring. The information comes from Draup's proprietary data. She can add the plugin from the listing page with the "Add to Claude" button and then ask about each company on her list.